A profit and loss report (P&L), a balance sheet, a cash flow report, and aging reports for accounts receivable (A/R) and accounts payable (A/P) can all be run from Claude by someone who keeps books in QuickBooks Online. A Claude marketplace listing names these as examples of reports that its plugin runs, and that plugin is Intuit QuickBooks.